**One cause of `Result: NOT SUPPORTED` on Linux**

A Linux machine that has no QEMU and UEFI firmware packages is reported as `Result: NOT SUPPORTED`, and it keeps getting that result until the packages are installed. The usual way to get them is the command that installs Claude Desktop (beta on Linux), because it includes them by default:

```bash
apt install claude-desktop
```

The result comes from `cowork-readiness-check`, the Claude Desktop readiness check, which confirms whether the device can run Claude's virtual machine and prints `Result: SUPPORTED` on a ready device.